**Review comments: runner image for a Claude Code self-hosted environment**

The change under review builds an image for runners in a Claude Code self-hosted environment, a feature in public beta on Team and Enterprise plans in which cloud sessions execute on the organization's own hosts. The image copies in a long-lived SSH key, sets a broadly scoped `GH_TOKEN` in the runner's environment, and attaches an instance profile wide enough for sessions to use.

**SSH key: remove.** An image should contain no long-lived SSH keys, cloud-provider credentials, or personal access tokens that grant more than a session needs. Mint in-session credentials, such as push tokens and API tokens, per session from the wrapper script.

**Clone access: handle separately.** The wrapper can't supply it, because the initial clone finishes before the wrapper runs. Use a `checkout` lifecycle hook. If every repository in a session is on github.com, `--use-anthropic-git-proxy` is the alternative.

**`GH_TOKEN`: remove.** Claude can use any GitHub credential that a session can read, with all the access that credential grants. The same concern applies to a personal access token and to the token that `gh auth login` saves for your account. With Anthropic-managed git, such a credential means Claude reaches GitHub directly instead of through Anthropic-managed git. Without Anthropic-managed git, a clone credential may remain in the image, provided it is tightly scoped.

**Instance profile: narrow.** The compute identity on the runner host, whether an instance profile or a node service account, should grant only what the runner itself needs. Sessions should get their own credentials from the wrapper script rather than inherit the host's.